An elevator-maintenance logging app has been resending credential renewals for an hour, each answered with `unauthorized_client`. The developer wants to know whether a setting can fix this or whether retries are pointless.

The place to look is the `error_description` field in the response from `auth.claude.com`. For a Linked billing token refresh (Claude Platform OAuth, a Beta Service), it usually names the cause, such as a missing default workspace or `offline_access` no longer being on the app. Nothing was revoked in those cases, so the developer fixes the setting and sends the refresh token again. There is one exception. If the operator service account, the account that the app's own back end uses to call Claude, was changed or archived, every refresh of a working token gets `unauthorized_client`, and sending again can't help.